**Why Claude sometimes just knows things**

Claude can often state a fact without being shown a document or running a search. That ability was not built as a reference work; it appeared because training a language model to predict text left facts embedded in its weights. Since weights are also known as parameters, this knowledge is called parametric memory. Its quality is uneven. A model completing a sentence with the most likely next words can produce correct information on one topic and incorrect information on another.